**Q: What do I see on screen once the entity-compliance tracker is built?**

After Claude generates the tracker file, the entity-compliance skill of the corporate-legal plugin (anthropics/claude-for-legal) has it show a short summary. The summary counts entities, total jurisdictions and filings tracked, then breaks filings down by status: current, due soon (the next 90 days), overdue, and unknown. Unknown items carry a note to confirm them with the registered agent. The top of the template reads:

```
Entity compliance tracker initialized.

Entities: [N]
Total jurisdictions: [N]
Filings tracked: [N]
```

Its closing line points you to `/corporate-legal:entity-compliance --report` to see what's due.